A freelance developer named Priya likes to keep a short inventory of every outside address her tools talk to, simply so she knows what is running in her setup. She is about to add DevExpress Blazor Components, a Claude marketplace plugin with skills for DevExpress Blazor controls, and asks whether it includes anything that reaches a remote service. It does. Under "What's included," the listing shows an item called Dxdocs, described as connecting to api.devexpress.com. Dxdocs appears alongside the plugin's skills, such as devexpress-blazor-grid and devexpress-blazor-charts, which generate or configure individual components. Priya adds one line to her inventory: DevExpress Blazor Components includes Dxdocs, which connects to api.devexpress.com.